**Q: My understanding is that I don't need a particular Claude subscription to use the Intuit QuickBooks plugin. Is that correct?**

That's correct as far as plans go. The Claude changelog of December 7, 2026 says the Intuit QuickBooks plugin is available on every Claude plan. The stated availability has two other conditions: the region is the US, and the platforms are web and desktop. A user in the US on any Claude plan can add the plugin from Plugins and connect an Intuit account to start using it.